On a farm management platform, separate agents handle irrigation schedules, seed orders and weather checks. The backend keeps a lookup table that records which agent made which request, so that each reply can be addressed to the right one.

That table can go. In a multiagent session of Claude Managed Agents (beta, header `managed-agents-2026-04-01`), the server automatically routes a response to the correct session thread, the place where one agent works. The client only identifies the call. For a permission request, it posts `user.tool_confirmation` with `tool_use_id`. For a custom tool's output, it posts `user.custom_tool_result` with `custom_tool_use_id`.

A confirmation in the Python SDK, where `event_id` is the ID of the pending call's event:

```python
client.beta.sessions.events.send(
    session.id,
    events=[
        {
            "type": "user.tool_confirmation",
            "tool_use_id": event_id,
            "result": "allow",
        }
    ],
)
```

The request names the session and the call, and no thread ID appears in it.